An operations lead drafting instructions for Claude wonders whether Claude may skim a long reference file and read only the opening part before it edits Word documents. The docx skill, which Anthropic's November 19, 2025 article on creating Skills presents as a real-world example, rules that out. Its editing workflow begins with "MANDATORY - READ ENTIRE FILE": Claude must read `ooxml.md`, about 600 lines, completely from start to finish, and the skill adds "NEVER set any range limits when reading this file." The reason lies in the content, because the file covers the Document library API and the XML patterns for directly editing document files. For redlining, meaning review with tracked changes, the skill repeats the requirement and tells Claude to pay special attention to two sections, "Document Library" and "Tracked Change Patterns".